A role that turns down a request carrying your external ID and a source identity it accepts is behaving unexpectedly, and an AWS organization policy blocking Anthropic might be the cause. Compare that with refusals where the external ID or source identity is absent or incorrect. IAM roles for an Amazon S3 bucket used as customer-owned storage (Enterprise Frontier Safeguards beta) are required to reject those requests, which come from Anthropic's daily check and from **Test setup**.